# Troubleshooting: the model keeps resending the same failing MCP tool call

**Symptom.** A language model calls a tool on a Model Context Protocol (MCP) server, the server rejects the arguments, and the next `tools/call` repeats the mistake. After several attempts the task fails and the user has to fix the input personally.

**A reported case.** MCP proposal SEP-1303 (created 2025-08-05) gave Cursor as an example. When a user supplied only a day and month, or a relative date, Cursor typically sent dates in 2024. It then repeated the same `tools/call` request 3 times and received no information about why the call was failing.

**Likely cause.** The server returns its validation failure as a Protocol Error, a standard JSON-RPC error such as:

```typescript
error: {
  code: -32602,
  message: "Invalid params"
}
```

SEP-1303 explains that in this situation the reason for the rejection never reaches the model. The task breaks down even though the model could have fixed the input. According to the proposal, models can learn from validation messages and retry with corrected parameters, provided the message lands in their context window.

**Why servers ended up this way.** SEP-1303 judged the tool error-handling guidance in the 2025-06-18 MCP specification to be ambiguous. It listed "Invalid arguments" under Protocol Errors and "Invalid input data" under Tool Execution Errors. Implementations diverged as a result, and useful feedback was lost.

**Fix.** Return the validation message as a Tool Execution Error, in the tool result with `isError: true`, so the model can read it. SEP-1303 is a Final, historical record, so check the current MCP specification for the exact requirements.